**Copy-paste text that keeps the summarizer away from tools**

*Someone mentioned a prompt that makes automatic compaction answer in plain text when function calling is on. What does it say, and can I use it everywhere?*

Use this as the `instructions` for threshold compaction (beta, Messages API) on requests that include `tools`:

```text
Summarize the transcript inside <summary></summary> tags. Include relevant information in the summary for continuing the task in the next context window. Do not call any tools while writing this summary; respond with text only.
```

The last sentence is the safeguard. With `tools` defined, the model in your request occasionally calls a tool while summarizing, and you receive a `compaction` block with `content: null` in place of a summary.

One place is excluded: message threads don't accept `instructions`, so this prompt can't be applied to them.